To put a number on the statistical uncertainty in a comparison of Claude API configurations, work from the eval's baseline run. Note how many cases it had (n) and how many times each case was really run (R, the reps). For the metric being targeted, compute the 95% confidence interval of the paired difference at that n × R, then take half of the interval's width. The result is called the noise floor.